**`reference_id` does not prevent duplicate user profiles**

`reference_id` is your own ID for a customer, sent when you create a Claude Platform user profile (a record in your organization that stands for the customer). It doesn't make creation repeatable without side effects: every create request makes a new profile, even when the `reference_id` is the same as before. For Linked billing, which is in beta, create the profile once and store the returned ID with the customer's record.